A game studio tested the Claude API with cURL and liked the character dialogue it got back. Its codebase is mixed: a C# level editor, a TypeScript web dashboard and Python build scripts. One programmer has begun writing a separate HTTP wrapper for each of them.

Anthropic provides client SDKs, which are client libraries for calling the Claude API from a programming language. Reference documentation exists for Python, TypeScript and C#, so each of the studio's three languages is covered. Other languages have libraries too, among them Java, PHP, Ruby and Rust. The programmer can start from the Client SDKs overview at https://platform.claude.com/docs/en/cli-sdks-libraries/overview and look up each library there. Credentials take little wiring: an SDK reads the `ANTHROPIC_API_KEY` environment variable automatically, and if that variable is unset it uses the credentials from an `ant auth login` sign-in.